`response.usage` logging is something to ask about before Claude API cost levers (candidate cost-cutting changes) are ranked on estimates. If the application already records it for each request, a representative day's worth turns the cache hit rate, the input/output split and thinking-token spend into measurements at zero API cost. The answer also settles the unit for savings ceilings: logs support a percentage of the current bill, while a code read with no other data supports only relative buckets.